**Writing to outputs before the sandbox window closes**

Outputs are where a Claude Managed Agents (beta) agent should write important artifacts when your workflow depends on sandbox contents. The deadline comes from sandbox retention: state is kept for just 30 days after the sandbox is created, activity adds no time, and afterward the files can't be recovered. Instruct the agent to do the writing while the window is still open.